**Q: One chat, one day, but its messages land in two buckets in List User Activity (Claude Enterprise Analytics API). Bug?**

It's expected. The endpoint's `chat_cowork_unified_metrics` holds two objects, `chat` and `sessions`. With the session counting change of November 20, 2026, a session starts when Claude first successfully runs a Bash command, creates a file, or edits a file in the chat on a UTC day. In chats that the gradual rollout had reached, messages before that moment began counting in `chat`, and messages after it in `sessions`. As a result, `message_count` could be higher or lower in each object.

In most chats, `connectors_used_count` and `distinct_connectors_used_count` split at the same point. Summing both objects doesn't restore the earlier connector figures, because each total could be higher or lower.